A support engineer is writing an internal runbook for Claude Code sign-in failures. Two teammates send him screenshots of what looks like the same AWS problem, yet the wording in the middle differs, and searching for one full message doesn't match the other.

Three Claude Code cloud credential errors share this shape: a fixed opening phrase followed by an action hint that varies with the user's setup. The stable leading phrases are:

- `AWS credentials expired or invalid`
- `AWS authentication failed`
- `Google Cloud credentials expired or invalid`

One example reads:

```text
AWS credentials expired or invalid · run /login and select "Claude Platform on AWS · refresh credentials", or run `aws sso login --profile myprofile` in another terminal · API Error: 401 ...
```

He should key each runbook entry on the leading phrase and tell readers to check their own hint for the action that fits their setup.